Deleting is the way to revoke access to an end user's stored third-party secrets in Claude Managed Agents (beta), and it can target one credential or the vault that contains it. Before that happens, every API key with access to the same workspace is able to name them at session creation, even though they belong to one person such as Alice. This behavior is the workspace scoping of vaults and credentials, a vault being the collection of credentials associated with an end user.